When a variant's results in a hillclimb eval look doubtful, the report can flag them with a WARNING badge that has a tooltip. You trigger this in the hillclimb/v2 state by giving that `Variant` a `suspicious` object, whose `note` property is a string.

```json
{ "id": "v3", "suspicious": { "note": "Score jump looks too large to trust." } }
```